"This went wrong" examples, together with bug reports and support tickets, form a source of eval inputs that `/claude-api build-eval` draws on for Claude-powered apps. The most valuable inputs are often the ones someone complained about. To find them, the workflow asks the user whether a channel or tracker exists where such reports collect. This source sits second in the order of preference, below production transcripts or logs and above hand-written examples and inputs synthesized from the codebase.